**Can I fetch a SPIRE token once at startup and keep using it for Claude API federation?**

*I'm new to SPIRE and figured I'd grab the token when my service boots.*

One fetch at boot won't last. Out of the box, SPIRE gives a JWT-SVID, the signed token holding your workload's SPIFFE identity, a lifetime of 5 minutes. A service that authenticates to the Claude API through Workload Identity Federation (WIF) therefore needs continuous rotation.

spiffe-helper can handle this. It is a sidecar utility that gets the JWT-SVID from the SPIRE Agent, saves it to a file, and fetches a new one before the old one expires. The lifetime is adjustable with `default_jwt_svid_ttl`, but Anthropic rejects tokens exceeding the federation issuer's maximum, 1 hour by default.